`.claude-plugin/marketplace.json` can sit beside the plugin folders in a directory you pass to Claude Code's `--plugin-dir` flag. In Claude Code v2.1.281 or later, the plugin folders still load, provided that same `.claude-plugin/` directory holds no `plugin.json`. Claude Code doesn't read the marketplace file in this case, so nothing is installed or enabled from it.